**Why scope `s3:ListBucket` if `s3:GetObject` is already limited?**

*Writing the IAM role for Enterprise Frontier Safeguards reviewers on Amazon S3. An unrestricted list permission seemed harmless.*

Limit it with an `s3:prefix` condition. Outside `transcripts/flagged/`, the rest of `transcripts/` in the Case bucket can hold requests that never lead to a Safety Case.

For this beta feature, reading a prefix takes three permissions: `s3:GetObject` on the prefix, `s3:ListBucket` on the bucket, and `kms:Decrypt` on the bucket's key. Reviewers who write response files need two more on top of those: `s3:PutObject` on `review-responses/*` and `kms:GenerateDataKey` on the key.